CMA_iterate_fix_failing_tests is a guided tutorial for Claude Managed Agents (CMA), and the example bank of the launch-your-agent skill calls it "The entry point." The tutorial teaches agents, environments and sessions, along with file mounts and the streaming event loop. Its vehicle for these lessons is a failing test suite, which the agent works on in a do→observe→fix loop.